Aisha builds a support agent for a furniture retailer. She wants a new session to start with the product notes the agent gathered earlier, and she needs the right value to point the session at them.

That value is the memory store's `id`. A memory store holds memories for an agent, and the `anthropic_beta_memory_stores` data source in the Anthropic Terraform provider (public beta) returns each store's `id` inside its `items` list. The `id` is a String, unique to the store, and has the form `memstore_...`. It is what you use to attach the store to a session.

```hcl
data "anthropic_beta_memory_stores" "all" {}

output "product_notes_ids" {
  value = [for s in data.anthropic_beta_memory_stores.all.items : s.id if s.name == "product-notes"]
}
```

Aisha finds the store by its human-readable `name`, then passes along the `id`.